**Six tasks, six skill names**

Six blockchain accounting tasks each have a named skill for Claude Code. Swap repricing under ASC 845 belongs to `tres-asc845-swap-reprice-skill`, balance validation to `tres-asset-balance-validation`, and cost basis management to `tres-cost-basis`. On-chain data collection goes to `tres-data-collection-commit`, ERP accounting rules to `tres-erp-rule-suggestions`, and adding an explorer transaction to the ledger to `tres-explorer-tx-to-ledger`. All six appear under "What's included" on the marketplace listing for the TRES Finance Plugin.